Tasks and MCP Apps are examples of the experimental features and protocol extensions of the Model Context Protocol (MCP), and none of the three MCP SDK tiers requires them. This holds even for Tier 1 (Fully Supported), which must implement every non-experimental feature, including optional capabilities like sampling and elicitation. Tier 2 and Tier 3 SDKs likewise carry no obligation to implement experimental features or extensions.